Mei-Lin administers a warehouse system whose Model Context Protocol (MCP) server has a dozen older prompts asking staff for quantities and shelf codes. A colleague wants one new prompt to arrive pre-filled, and she fears that the older dozen will all need rewriting first.

They won't. These prompts are elicitation requests, MCP's way for tools to request information on demand. SEP-1034 (created 2025-07-22, status Final) added an optional `default` to string, number and enum schemas, and it describes the change as fully backward compatible with no breaking changes. Existing elicitation requests continue to work unchanged.

Her colleague can add `default` to the new prompt's properties, such as `default: 10` on an integer quantity field, and the older requests stay exactly as written. SEP-1034 does not reflect protocol changes made after it was finalized, so the current MCP specification and its changelog are where she confirms requirements.